PDF Tools, listed in the Claude marketplace, fills W-9s, 1099s, rental applications, waivers and any fillable PDF. It also stores personal or business details as reusable profiles, which are saved sets of details that can be applied to later forms. The plugin's profile tools are `save_profile`, `load_profile`, `list_profiles` and `fill_with_profile`.